**Q: I'm new to all this and I keep seeing add-ons for Claude. Is there one that lets Claude get at the US government-style list of provider ID numbers for healthcare? What would I even look for?**

Look for the listing called "NPI Registry" in the Claude marketplace. NPI stands for National Provider Identifier, and the listing is for the NPI Registry Connector, which gives Claude access to the US National Provider Identifier (NPI) Registry. Its short description reads "Access US National Provider Identifier (NPI) Registry", and the page has an "Add to Claude" link that opens in a new tab. The listing describes that registry as containing information about all HIPAA-covered healthcare providers in the United States.